**Q: We archived a Managed Agents memory store, then noticed an old token in one of its files. Is it frozen, or can we still clean it up?**

You can still clean it up. Archiving a Claude Managed Agents memory store (public beta) blocks new session attachments, updates to the store, and creating or updating its memories, which are the text files it holds. Four actions remain available through the API: reading its memories, deleting its memories, redacting past memory versions, and deleting the store itself.

Memory versions are the immutable `memver_...` snapshots recorded for each change. For your token, delete the memory that contains it and redact the affected versions. Editing the file in place isn't possible, since memories in an archived store can't be updated.